A circuit-design tutor has a "think harder" switch beside the chat box. Students flip it freely, and the backend responds by turning thinking on or off, or by changing the top-level `output_config.effort`, from one request to the next. Cached lesson history keeps getting rewritten.

On the Claude API, toggling thinking between requests invalidates the messages cache on all models, and changing `output_config.effort` behaves the same way as changing thinking parameters. On models that render the thinking configuration ahead of tools and system, those two caches are invalidated as well.

The recommended setup is to pin thinking and effort per route instead of varying them per request. For effort specifically, supporting models such as Claude Sonnet 5.6 accept a mid-conversation system message carrying `output_config`, behind beta header `mid-conversation-output-config-2026-07-01`, which makes the change after the cached prefix.